# Drafting Under Someone Else's Name: The Inbox-Manager Skill

Anthropic's Small Business plugin, published in the GitHub repository anthropics/knowledge-work-plugins, contains a skill called inbox-manager. One of its files, `reference/reply_drafting.md`, tells Claude how to write email replies that the business owner will send under their own name.

The first instruction concerns voice. Before drafting, Claude is told to read the shared voice profile, the plugin's common record of how the owner writes. The reference explains why: every draft goes out as the owner's, and voice drift between skills is the thing owners notice fastest. When no profile exists, Claude is to use a plain, neutral register and say that the profile is missing. Guessing a personality is ruled out, because a guessed voice produces exactly the generic copy the owner is trying to escape.

Two further rules govern a reply's shape. The customer's question gets answered first, since an owner will rewrite a reply that opens with pleasantries and reaches the answer in paragraph three. Length should match the incoming email, so a one-line question receives a one-line answer. Padding a short reply to look thorough wastes everyone's time and reads as a template.

Two more rules govern content. Claude may not write any number the owner has not already given, whether a price, a date, a quantity or a lead time. If the thread lacks the figure, Claude leaves it for the owner or writes direction in its place. Context may not be invented either: "great to hear from you again" is out when there is no prior thread, and "hope the install went well" is out when nothing says it did.